Before committing engineering time, a CTO asks whether an integration her team builds for Claude will lock them into one AI vendor. Anthropic's October 31, 2025 article "What is Model Context Protocol?" says the Model Context Protocol (MCP) is not exclusive to Claude: it is an open-source protocol. According to the article, Claude pioneered adoption of MCP, and other AI providers have now adopted the same protocol, which allows anyone to connect to the same ecosystem of MCP servers. An MCP server is how a company makes its product's tools and data available to AI, and an MCP client is how an assistant connects to it. Her team can therefore build one MCP server, and it will work with any AI assistant that has implemented an MCP client.